After installing the Claude app on his Android phone and signing in, a game developer called Oskar stares at a row of unlabeled icons. He wants his coding sessions and keeps tapping around without finding them.

Claude Code sessions sit behind the **Code** tab in the navigation of the Claude mobile app, on both iOS and Android. When the tabs show only icons, Code is the square with `< >` inside, so that is the one Oskar taps to reach his sessions.

If he would rather begin something new, he can open this address on his phone, and it starts a new Code session in the app:

```text
claude.ai/code/new
```

Should the Code tab be absent altogether, his plan or organization may not include these features.